**The `content_sha256` precondition**

A precondition is a condition that a memory must meet for the Claude API's beta Update a Memory endpoint to apply a change. It has `type: "content_sha256"` and a `content_sha256` string field with the expected hash of the stored memory. The hash is 64 lowercase hexadecimal characters, matching `^[a-f0-9]{64}$`. Typically it is the `content_sha256` that an earlier read or list call returned. A failed condition produces HTTP 409.

```json
{"precondition": {"type": "content_sha256", "content_sha256": "<hash from an earlier read>"}}
```